# Design note: wrapping plugins, RBAC groups and spend limits from the Anthropic Rust SDK

Our admin library wraps three beta resources of the Anthropic Rust SDK (anthropic-sdk-rust), all under `client.beta().organization()`: `plugins()`, `rbac_groups()` (role-based access control groups) and `spend_limits()`. We considered a single trait for all three.

**Plugins and groups have the same five methods.**

| Operation | `plugins()` | `rbac_groups()` |
| --- | --- | --- |
| `create` | `POST /v1/organizations/plugins` | `POST /v1/organizations/rbac_groups` |
| `retrieve` | `GET /v1/organizations/plugins/{plugin_id}` | `GET /v1/organizations/rbac_groups/{rbac_group_id}` |
| `update` | `POST /v1/organizations/plugins/{plugin_id}` | `POST /v1/organizations/rbac_groups/{rbac_group_id}` |
| `list` | `GET /v1/organizations/plugins` | `GET /v1/organizations/rbac_groups` |
| `delete` | `DELETE /v1/organizations/plugins/{plugin_id}` | `DELETE /v1/organizations/rbac_groups/{rbac_group_id}` |

On both resources `update` uses `POST`, so request logs tell it apart from `create` by the ID in the path. The plugin methods take `PluginCreateParams`, `PluginRetrieveParams`, `PluginUpdateParams`, `PluginListParams` and `PluginDeleteParams`. Their group counterparts take `RbacGroupCreateParams`, `RbacGroupRetrieveParams`, `RbacGroupUpdateParams`, `RbacGroupListParams` and `RbacGroupDeleteParams`.

Return types line up as well. `create`, `retrieve` and `update` give `BetaPlugin` or `BetaRbacGroup`, and `list` gives `Page<BetaPlugin>` or `Page<BetaRbacGroup>`. Deletion has a dedicated type on each side, `BetaDeletedPlugin` and `BetaDeletedRbacGroup`.

**Spend limits match on three operations.** `retrieve(SpendLimitRetrieveParams)` reads `GET /v1/organizations/spend_limits/{spend_limit_id}` into a `BetaSpendLimit`. `list(SpendLimitListParams)` reads `GET /v1/organizations/spend_limits` into `Page<BetaSpendLimit>`. `delete(SpendLimitDeleteParams)` sends `DELETE /v1/organizations/spend_limits/{spend_limit_id}`, and its result is named `SpendLimitDeleteResponse`, which departs from the `BetaDeleted` prefix of the other two.

**Decision.** The shared trait covers `retrieve`, `list` and `delete`, with associated types for parameters, items and delete results. A second trait adds `create` and `update` for plugins and groups only.